**No inference provider configured in Claude Desktop. Which mode does it start in?**

Usually standard mode. `inferenceProvider` is the managed-configuration key that selects the inference backend and activates third-party mode, the mode that Claude Desktop on 3P runs in. When that key is unset, the app opens in standard mode.

There is one exception: a different key can ask for third-party mode. `bootstrapUrl`, shown in the app as "Bootstrap config URL", is an example of such a key. An empty `inferenceProvider` is therefore no guarantee of standard mode. If a machine without a provider still comes up in third-party mode, look through the rest of its managed configuration for a key such as `bootstrapUrl` that requests it.